Users on Remote Control clients, meaning mobile or web, could run `/context`, `/exit` and `/reload-plugins` in Claude Code beginning with release 2.1.110. That release also gave Claude a way to reach a mobile device, provided that Remote Control is enabled and the config "Push when Claude decides" is enabled too. The capability came as a push notification tool.